**Q: Big number, small label, some stats and a gradient at the top of a web page. Does Anthropic's frontend-design skill ban that?**

It isn't banned, but it needs justifying. The frontend-design skill in anthropics/claude-plugins-official calls a big number with a small label, supporting stats and a gradient accent the default treatment for a hero, which is the first thing viewers see on a web design. Claude is told to use it only if it is truly the best option.

The skill's preferred opening is the most characteristic thing in the subject's world, presented in whichever form suits it best. That could be a headline, an image, an animation, a live demo, an interactive moment or another treatment, chosen deliberately.